Telegram, Discord, iMessage and fakechat are the existing Claude Code channels included in the research preview. A channel is an MCP server that pushes events such as chat messages into a Claude Code session, and any of these four can be used instead of building a custom one. Team and Enterprise organizations must explicitly enable channels before using them.